Field technicians use a laptop app, written in Rust, that talks to a Managed Agents session about equipment faults. Connectivity at remote sites is patchy. After each drop the app either loses part of the agent's answer or, when the developer replays everything, shows messages twice.

The Rust SDK's beta Managed Agents methods support a lossless reconnect in three steps. First open the event stream again. Then read the session's history. Finally, skip every event ID that the app has already handled.

```rust
let events = client.beta().sessions().events();
let mut stream = events.stream(&session.id).await?;
let history = events.list(&session.id).auto_pager();
```

A new stream delivers only later events, so the history supplies what happened during the gap. Recording each handled ID prevents the duplicates. Use this path whenever the stream ends or `try_next()` fails before the turn is over.